Cyera says on its Claude Marketplace listing that it can "Eliminate the Visibility Blindspot." The method it describes is a continuous, real-time inventory of all of an organization's agents, covering both sanctioned agents and shadow agents. Alongside the inventory, Cyera maps the agents' dependencies, their tools and their data connections.